`ANTHROPIC_API_KEY` is the environment variable that serves as the fallback credential for the Anthropic Terraform provider. The provider's README says to set it to an Admin API key if the user can use neither of the two methods listed before it: a workload identity federation profile in a pipeline, or a login with the `ant` CLI at a terminal.